This `subscriptions/listen` request, from the Model Context Protocol (MCP) specification version 2026-07-28, opens a notification stream for tool-list changes and for updates to one file:

```json
{
  "jsonrpc": "2.0",
  "id": 1,
  "method": "subscriptions/listen",
  "params": {
    "_meta": {
      "io.modelcontextprotocol/protocolVersion": "2026-07-28",
      "io.modelcontextprotocol/clientInfo": {
        "name": "ExampleClient",
        "version": "1.0.0"
      },
      "io.modelcontextprotocol/clientCapabilities": {}
    },
    "notifications": {
      "toolsListChanged": true,
      "resourceSubscriptions": ["file:///project/config.json"]
    }
  }
}
```

The `_meta` object holds the protocol version, the client's name and version, and its capabilities. The `notifications` object is the filter that selects event types: `toolsListChanged` is set to `true`, and `resourceSubscriptions` names the URI `file:///project/config.json`.